**`Model "<model>" isn't recognized`**

`Model "<model>" isn't recognized` opens two Claude Code warnings. The version ending `context assumed to be <N> tokens` applies to a name Claude Code doesn't know, such as a gateway or custom model ID, and states the context window it assumes. The version ending `did you mean "<suggestion>"?` proposes a correction for a mistyped name.

```text
Model "<model>" isn't recognized · context assumed to be <N> tokens
Model "<model>" isn't recognized · did you mean "<suggestion>"?
```